# Worked Example: Adding an AWS Setting to the Anthropic Terraform Provider

A contributor to `anthropics/terraform-provider-anthropic` has added a new provider setting for AWS on a branch that targets `main`. She wants to run tfcompat, the repository's breaking-change check, before she opens a pull request.

Her first task is the seeds file. The repository asks anyone who adds a provider setting for AWS or Google Cloud to add an entry to `tools/tfcompat/seeds.json`, so she adds one for her new setting. A Google Cloud setting would call for the same step.

Next she checks her tools. tfcompat needs Go, and it needs Terraform 1.15 or later. She has both installed.

From the root of the repository she then runs two commands:

```sh
git worktree add ../base origin/main # or the branch your change targets
go run -C tools/tfcompat ./cmd/tfcompat -seeds "$PWD/tools/tfcompat/seeds.json" "$PWD/../base" "$PWD"
```

The first command creates a worktree at `../base`. She uses `origin/main` because her change targets that branch; for a change aimed at another branch, she would name that one. The second command starts tfcompat and passes it the seeds file that she just edited, followed by the base worktree and her own checkout.

With those two paths, tfcompat builds the provider from the base and again from the head, the code with her AWS setting in it. It runs Terraform's validate and plan under both builds, using the same configurations for each.